**`allowManagedModsOnly` for apps that embed Claude Code**

`allowManagedModsOnly` is an option of the Claude Code policy plugin. Version 2.1.328, released on November 19, 2026, added support for apps that embed Claude Code to switch the option on. The embedding app does not get the final say, because an admin's managed settings still win.